**Questions about ranking on Google**

"What is wrong with my site's SEO?", "Why doesn't it show up or rank on Google?" and "How can I improve it?" are the kinds of request that one part of a Pagespool plugin for Claude is meant for, according to that part's own description. The result is a search engine optimization audit of the site, with fresh titles and meta descriptions for pasting in. This part is called website-seo-audit, and it ships inside the Website SEO Audit plugin.